Anything that sits between your clients, your self-hosted Claude Managed Agents server, and your inference provider may need attention during an upgrade. Start with the version: only upgrades from 0.16.0 or an earlier release are affected. Next, trace both directions of traffic, inbound to the server and outbound to the provider that handles model calls. If either path crosses a proxy, a firewall, or a model gateway, the network checks for those components are part of your upgrade.